Every time Tomás asks an AI tool to restyle his gym's class booking page, he types "make it look good", dislikes the result and tries the same words again. He is a backend engineer and would never describe a function that loosely.

"Discernment for user experience", a lesson in Claude Academy's "AI Fluency for Builders" course, names the problem directly: "make it look good" is a wish, not a spec, and it produces nothing useful. The lesson tells builders to describe the experience with the same precision they would give a function. Tomás can state which information appears first, which steps a member follows to book a class, how the page acknowledges a booking, and what it tells the member to do when a booking fails.